**Q: I assumed `claudeMdExcludes` in Claude Code takes paths relative to the project, and that my local list replaces the project's list. It isn't behaving that way. What am I missing?**

Both assumptions are off. `claudeMdExcludes`, the setting that skips specific CLAUDE.md files, is matched against absolute file paths using glob syntax. Write either a full path or a glob such as `**/monorepo/CLAUDE.md` that matches the absolute path. As for layering, you can configure the setting in user, project, local, or managed policy settings, and the arrays merge across those layers. Your local entries are therefore combined with the project's entries instead of replacing them. Whichever layer you use, an organization's managed CLAUDE.md can't be excluded with this setting.